No company code is needed for a participant whose employer does not permit working in their own repo during the session, because Anthropic supplies a practice repo for that case. Those whose companies do permit it work in their own repo. Anthropic also asks each attendee to bring one engineering project to hand off. These arrangements are for the Claude Code, Level 2 workshop.